Kofi trains models on his department's GPU cluster. In the standalone Claude Science app, jobs went straight there, but after moving his projects to Claude the cluster is nowhere in sight.

Remote compute, meaning machines such as HPC clusters and lab servers used for GPU and other large jobs, doesn't move with the projects. He has to set it up again in Claude. This is available on Pro, Max and Ultra, and on Team and Enterprise where it's available if the admin allows it. Kofi is on Max, so he can connect the cluster himself. There are two ways: over HTTPS with remote control, which is the recommended choice, or over SSH. A colleague on an Enterprise plan would first check with her admin that remote compute is allowed.